A kitchen timer sits next to Devon's laptop. He is a graduate student who loses whole afternoons talking through his thesis with Claude, and he keeps forgetting to wind the timer. Claude's break reminder replaces it. This optional control gives a gentle nudge once he has spent a set amount of time with Claude in a day, and Devon picks that amount himself. Because the reminder is not a hard lock, he can keep working past it when a chapter is going well. The feature is in beta on Free, Pro, Max, and Ultra plans. Devon sets it in Claude on the web or Claude Desktop by opening Settings > Wellbeing (Settings > Time and focus in the older layout) and using the dropdowns under Break reminders.